The dependency bump in the `anthropic` Python SDK's 0.x to 1.x upgrade is the step that changes the declared version of the package. A project already on 1.x skips this step. The remaining work is a call-site cleanup, meaning edits to the places where the code uses the SDK. Checking the declared and installed versions first shows whether this case applies.